**I'm scripting our Enterprise Frontier Safeguards rollout, and attaching the bucket returns `baa_confirmation_required`. I assumed there's a confirmation flag I add to the request body. Which one is it?**

The fix is in the Claude Console. The code `baa_confirmation_required` means that your organization has a Business Associate Agreement (BAA). To get past it, turn on Enterprise Frontier Safeguards (EFS, in beta) in the Claude Console and select the checkbox about protected health information.

You find this code in `error.details.error_code` when an Admin API request to attach a customer-owned Amazon S3 bucket to a workspace fails. The failed request changes nothing, unless its `message` lists changes that were saved.